**Q:** We have a registration page, a login page, and an account settings page. What label options exist for the Claude sign-in button so the text reads naturally on each?

**A:** Claude Platform OAuth (beta) lets you pick any of six phrases for the sign-in button:

- Sign in with Claude
- Sign up with Claude
- Continue with Claude
- Log in with Claude
- Link your Claude account
- Link your Claude identity

So your registration page could show "Sign up with Claude", the login page "Log in with Claude", and settings "Link your Claude account". Don't borrow "Link your Claude organization" here: that phrase belongs to the separate Linked billing button. Because the service is prerelease, its behavior can change during the beta.